A language-school startup hosts its product on Google Cloud, while a partner it may merge with uses AWS. Before building an agent that prepares lesson materials, the lead developer wants to know whether the same agent service is offered on both sides and how mature it is.

Claude Managed Agents is in beta everywhere it is available. It is offered on four platforms:

- Claude API
- Amazon Bedrock
- Claude Platform on AWS
- Claude Models on Google Cloud (Anthropic managed)

The startup is covered by the Google Cloud option, and the partner has two AWS options. The feature's beta header is:

```
managed-agents-2026-04-01
```

Supported models include `claude-opus-5-6`, `claude-sonnet-5-6`, and `claude-haiku-5-5`. The team should plan with the beta status in mind on whichever platform it picks.